A marketing manager at a furniture retailer compared this spring's email campaign with last autumn's and found spring far ahead. The arithmetic is right, yet she suspects the setup itself may be off.

The first step of the validate-data skill, part of Anthropic's Data Analyst plugin, reviews methodology and assumptions before any calculation is verified. It has Claude examine five things. Question framing asks whether this is the right question and whether it could be read differently. Data selection asks whether the right tables and an appropriate time range were used. Population definition looks for unintended exclusions. Metric definitions should be clear, consistent and match how stakeholders understand them. Baseline and comparison asks whether time periods, cohort sizes and contexts are comparable.

That last item speaks to her worry about spring versus autumn. She submits the comparison with `/validate-data`.